The `audit-support` skill belongs to the finance plugin in Anthropic's `knowledge-work-plugins` GitHub repository. It supports SOX 404 compliance, meaning management's assessment of internal controls over financial reporting, through control testing methodology, sample selection and documentation standards. Its description says to use it when generating testing workpapers, selecting audit samples, classifying control deficiencies, or preparing for internal or external audits. The skill's frontmatter includes these lines:

```yaml
name: audit-support
user-invocable: false
```